**What supports code generation, documentation and testing at Travelers**

Generating and analyzing code, producing documentation, and testing are engineering practices that Travelers is advancing with an Anthropic product. In its customer case study on Travelers, Anthropic groups these under "modern engineering practices" and names the product that advances them: Claude Code. The list is introduced with "including," so these are given as examples of the practices involved.